**The new task ran in the wrong folder**

Priya maintains a payments service and a marketing site. She typed a task about the marketing site into the Claude Code screen that lists her running jobs, then found Claude searching the payments code.

That screen is agent view, a research preview feature of Claude Code opened with `claude agents`. It dispatches background sessions, which are full conversations that run without a terminal attached. By default, a new session runs in the directory from which agent view was opened, and Priya had opened it inside the payments folder. The simplest fix is to open it in the right place:

```bash
cd ~/code/marketing-site
claude agents
```

One exception applies: when the list is grouped by directory, a dispatched prompt goes to the selected row's directory.